**Header values that telemetry matches on in the Claude SDKs**

Telemetry matches on a set of header values that Anthropic's Claude SDKs have in common, so a contributor is told never to rename one of them. Those values travel in `x-stainless-helper`, which is merged by way of the helper that already exists for the job. It is one of two list-valued headers whose entries are joined with commas; the other is `anthropic-beta`.